**Is there a Claude plugin meant for SAP CAP work? I keep seeing "CDS MCP" and can't tell what it is.**

CDS MCP is a plugin listed in the Claude marketplace, and it is aimed at that kind of work. It provides a Model Context Protocol (MCP) server for AI-assisted development of CAP applications. CAP stands for the SAP Cloud Application Programming Model, so the plugin targets projects built on that model. Its marketplace listing describes it as a "Model Context Protocol (MCP) server for AI-assisted development of CAP applications." The listing also names what it searches: CDS models and CAP documentation.